Code that validates Claude API model IDs has to accept two shapes. One ends in a snapshot date and follows `claude-{name}-{major}-{minor}-{YYYYMMDD}`, as `claude-haiku-4-5-20251001` does. The other has no date and follows `claude-{name}-{major}[-{minor}]`, as `claude-sonnet-4-6` and `claude-opus-5` do. Which shape a model uses depends on one boundary: the dated shape belongs to models older than the Claude 4.6 generation, and the dateless shape belongs to that generation and everything after it.